**Q: We're promoting a summarizer from Claude Haiku 5.5 to Claude Sonnet 5.6. It rewrites older messages in the history between calls. Anything to worry about?**

Yes, that rewriting is one of the biggest trouble spots. On Claude Sonnet 5.6, edits to earlier turns return errors: when a Messages API request sends thinking blocks back, everything before them has to stay unchanged.

Two other major changes apply when you come from Claude Haiku 5.5. Thinking can't be disabled on Claude Sonnet 5.6, so drop any setting that turns it off. Forced tool use returns an error too, which leaves `auto` and `none` as the tool choices in place of `any` and `tool`. Expect a higher price per token than on Claude Haiku 5.5.